`includeGitInstructions` is a Claude Code settings key that, when set to `false`, turns off the built-in commit and pull request instructions along with the git status snapshot. The environment variable `CLAUDE_CODE_DISABLE_GIT_INSTRUCTIONS=1` does the same. In the Claude Agent SDK this matters even for agents with a custom `systemPrompt`: the commit and pull request instructions are part of the Bash tool's description, so they reach Claude unless you switch them off.